A hospital supplier's data protection lead, Tomás, set up the Privacy Legal plugin for Claude months ago. The colleague who used to receive urgent matters has since left, and Tomás wants to swap in one new name without answering all the setup questions again.

The plugin's `customize` component is built for this. Its Claude marketplace listing describes it as guided customization of the privacy practice profile, letting a user change one thing without re-running the whole cold-start interview, which is the first-run step that learns the user's practice. Escalation contacts, the item Tomás needs, are among the things it can adjust. Risk posture is another, and so is the DPA playbook, against which Data Processing Agreements (DPAs) are reviewed. Tomás can use `customize` for the single edit and skip a repeat of the full interview.